`find_standard_statement` is the Learning Commons Knowledge Graph call that the k12-check-for-understanding skill (anthropics/k12-teacher-skills) uses to resolve a math standard. The skill has Claude infer the standard's code from the topic and then make this call:

```
find_standard_statement(code="<code>", academicSubject="Mathematics")
```

When the call returns nothing, Claude is instructed to retry with `keywords=[...]`, filling the list with the distinctive content words.